The offer to compare current against proposed in Advisor Center, made at the close of the portfolio-rebalance-review skill in Anthropic's Claude for Financial Advisors plugin, must disclose that it saves something. The skill's wording is: *"compare today's book against the proposed one in [platform], which saves the proposed book to your library there as "[name]" (I can't delete it afterwards)"*. Accepting runs Step 4b, the historical performance comparison of the two books, and counts as the advisor's agreement to that save.